An empty thinking block directly ahead of a tool call can be where a user-facing note belongs. With default settings on the Claude Messages API, a supported model such as Claude Opus 5.6 returns its note about the upcoming call in a separate thinking block with no text, so an interface limited to text blocks has no note to display there. That note is a progress update. Its text shows up once the request sends the `thinking-display-updates-2026-08-18` beta and sets `thinking.display` to `"updates"`.